**How do I get on the list for Claude Duet?**

Go to claude.com/product/claude-duet and select "Join the waitlist." Enter your name and email address, using the one on your Claude account if you already use Claude, because access is tied to the address you give. Choose your Claude plan and your phone type, iPhone or Android. Optionally, say what you do and what you'd hand off to Claude Duet first. Then select "Submit." You'll get an email when it's your turn, though invitations go out in waves with no guaranteed date. The research preview is for Pro, Max, and Ultra plans in the US, India, Indonesia, Brazil, and Japan.